**What makes an AWS account a good or bad pick for offering ZDR on Amazon Bedrock?**

A good pick is one that can end up carrying eligible end customers and nothing else. Opting in applies zero data retention (ZDR) to everything the account sends to the models in AWS's program. End customers who aren't eligible, along with your company's own usage, belong in another account that you don't opt in.

A bad pick is an account that already serves end customers with Enterprise Frontier Safeguards. Choose a different account for ZDR in that case.

Also expect a possible gap in coverage: AWS's program might not include every model that your terms cover. You verify that later, when you check the models and set the retention mode.